Dozens of internal functions sit behind a theater box-office assistant: seat lookup, holds, refunds, a slow report builder. The developer currently asks Claude to name a function in plain text and then parses the reply by hand.

Custom tools replace that workaround, and they are available on Claude Models on Google Cloud (Anthropic managed), including async tools. The offering also has forced tool use, parallel tool use, programmatic tool calling, the tool search tool, strict tool use and fine-grained tool streaming. None of these is marked beta. With so many functions, the tool search tool is worth a look, and async tools are a candidate for the report builder.

Four related pieces are in beta: the tool runner, the tool runner compaction helper, the MCP connector and client-side MCP helpers. Each feature's page lists supporting models under **Availability**.